**What goes in `external_storage_id` when updating External Storage?**

On the Claude API's beta Update External Storage endpoint, `POST /v1/organizations/external_storage/{external_storage_id}`, that path parameter is a string holding the External Storage ID. These IDs begin with `estrg_`, for example `estrg_01SDCCSbTxrXDpWc1phhtcfK`.

One exception applies. If you are going through Claude Platform on AWS and the storage's `provider_config.type` is `aws`, its ID is the bucket's ARN rather than an `estrg_` value, so the ARN is what you put in the path. External Storage is the bucket in your organization's own cloud account where Anthropic writes inference data.